A solo developer maintains a recipe app that already sends requests to Claude. She would like answers to point to the exact lines of the cookbooks users ask about, but she dreads setting up somewhere to keep files or rebuilding around a different interface.

Anthropic's Citations feature avoids both concerns. It does not require file storage, and it integrates with the Messages API. Source documents, in PDF or plain text form, are added to the context window, and the API chunks them into sentences before passing them to the model with the user's query. In its announcement of June 23, 2025, Anthropic gave those two properties, no file storage and Messages API integration, as the reasons the approach offers flexibility and ease of use.